**I listed our org in `allowedAdminConsoleOrgUUIDs`, so the machine has to run our console hooks now, right?**

No. `allowedAdminConsoleOrgUUIDs` doesn't change whether a computer accepts the commands that your organization sets for Claude Code in the Enterprise Admin Console, such as `hooks` and `statusLine`. The key that matters is `forceLoginOrgUUID`.

When the computer's managed settings name your organization in `forceLoginOrgUUID`, the computer accepts your commands. When it has no managed settings, or they don't name your organization in that key, acceptance depends on the user account. Claude Code in the terminal accepts your commands in an account only if no other organization's commands ran there in the last 30 days.